**Is there an API for controlling which websites a Claude Tag Bundle can reach?**

Yes. The Claude Tag Bundle Domains endpoints, part of the beta organization area of the Claude API, manage the hosts that a Bundle allows or blocks. Each such rule is called a Bundle Domain. All the endpoints share the path prefix `/v1/organizations/claude_tag/bundles/{bundle_id}/domains`, where `{bundle_id}` identifies the Bundle.

Five operations are available. List (`GET`) and Create (`POST`) act on that collection path. Get (`GET`), Update (`POST`) and Delete (`DELETE`) act on one Bundle Domain, with `/{domain_id}` added to the end of the path.